During a code review at a veterinary practice network, someone spots the word "beta" in the headers of the service that uploads discharge-note instructions to Claude. The team wonders whether it must rewrite the integration before something breaks.

There is no such deadline pressure. The service uses the Skills API, which manages Agent Skills (folders of instructions, scripts and resources), and that API is out of beta. It needs no beta header at all. Requests still carrying `anthropic-beta: skills-2025-10-02` go on working and go on receiving beta-shaped responses, so migrating is the team's choice.

The switch happens when the header is dropped: from then on, responses use the current shapes, with fields such as `display_name` and `latest_version_id`. In the Python SDK, call `client.skills` instead of `client.beta.skills`, because earlier SDK releases send the header from the beta namespace even when no beta names are passed.